**Finding the TXT record for a Google KMS key**

DNS authentication to the official MCP (Model Context Protocol) Registry, which is in preview, needs a TXT record containing the public key, in this shape:

```text
${MY_DOMAIN}. IN TXT "v=MCPv1; k=ed25519; p=${PUBLIC_KEY}"
```

When the key lives in Google KMS, the `mcp-publisher` CLI tool prints this line under the label "Expected proof record", ready to copy. It appears on a first login attempt made with the `google-kms` form of the DNS login command:

```bash
mcp-publisher login dns google-kms --domain="${MY_DOMAIN}" --resource="projects/${MY_PROJECT}/locations/global/keyRings/${MY_KEYRING}/cryptoKeys/${MY_KEY_NAME}/cryptoKeyVersions/1"
```